`bundle_attachment_not_supported` is a `400` error in the Claude Tag API (beta, Claude Enterprise organizations only). It means that the Bundle has an unsupported attachment, such as one to a project or to an Enterprise Grid as a whole. Deleting that Bundle's credentials still works, but every other change to its contents returns this error. A Bundle target records a Bundle attached to one Slack channel or workspace, and most unsupported attachments have none, so the Bundle's target list might not show the cause.